**My `total_tokens` is far bigger than uncached input plus output. I thought that's all it summed. Bug?**

It isn't a bug. In the Claude API's beta Get Token Usage By Dimension endpoint (`GET /v1/organizations/analytics/usage`), `total_tokens` is the total across all token types, so cached input counts too.

The example response shows the arithmetic: 1,284,500 uncached input tokens, 3,200,000 cache-read tokens, 0 cache-creation tokens and 891,000 output tokens give a `total_tokens` of 5,375,500. Adding only uncached input and output would give 2,175,500, leaving out the 3,200,000 tokens read from the cache. The same value drives ranking, because the default `order_by` is `total_tokens`.